**Why the second login server in the list is never tried**

A platform engineer at a university, Mei, listed two login servers for a research-data MCP server: an old one first and the new one second. Staff using Claude for Excel through Google Cloud Vertex AI keep getting the old one.

The Claude for M365 add-in on a third-party platform reads the first entry of `authorization_servers` in a connector's protected-resource metadata (the RFC 9728 document in which an MCP server names its authorization server) and no other entry. Mei needs to put the new server first.

She should check `resource` too. The add-in uses this metadata only if `resource` is on the MCP server's origin, at the server's path or a parent of that path. For `https://mcp.example.com/mcp`, this metadata qualifies:

```json
{
  "resource": "https://mcp.example.com/mcp",
  "authorization_servers": ["https://auth.example.com"]
}
```

A `resource` on another host would not qualify.